Logs from a moving company's crew scheduler show a few responses ending with `stop_reason` `"max_tokens"`. The scheduler uses Claude Sonnet 5.5 at `low` effort with structured outputs, which return schema-matching JSON. It currently accepts any reply that parses.

With structured outputs at `low` and `medium` effort, Claude Sonnet 5.5 occasionally keeps thinking until it reaches `max_tokens`, the limit that thinking and the reply both count toward. At `high` effort and above, this almost never occurs.

The scheduler needs a check ahead of its parser. Any response whose `stop_reason` is `"max_tokens"` counts as failed, even if its text holds valid JSON, and the request should be retried. The limit itself needs balance: `max_tokens` should be high enough for the thinking plus the JSON, but no higher than the company is willing to spend on one attempt.